Account retention mode is an Amazon Bedrock setting that a platform (a company serving Claude to its own end customers) configures Region by Region. It is a precondition for serving Claude Opus 5.6 or Claude Fable models to end customers who aren't on Enterprise Frontier Safeguards (EFS). The platform sets the mode on its AWS account in every Region that it uses, as this AWS CLI call does for `us-east-1`:

```bash
aws bedrock put-account-data-retention --mode aws_review --region us-east-1
```

Amazon stores and reviews those customers' requests if they are retained.